**Upgrading to Claude Enterprise without talking to sales**

Tomás administers Claude's Team plan for a 30-person consultancy and wants Enterprise features without negotiating a contract. The self-serve Enterprise migration fits:

1. Go to claude.ai/upgrade and click "Get Enterprise plan."
2. Choose "Upgrade an existing organization" and select the Team plan organization.
3. Add seats for all team members. Enterprise organizations have a 20 seat minimum.
4. Set a per-user spend limit and a starting usage balance for the whole team.
5. Check the payment information saved from earlier Team payments, and click the pencil icon to change it. The migration supports only credit card payments.
6. Review the order summary and click "Confirm upgrade."

Migrating from Team to Enterprise through this pathway is not reversible, so Tomás should make sure Enterprise is the right fit before he begins.